**`<meta name="color-scheme">` alongside `applyDocumentTheme`**

The `<meta name="color-scheme">` tag stays in an MCP App's document head even when the app calls `applyDocumentTheme`, the `@modelcontextprotocol/ext-apps` helper that also sets `color-scheme` at runtime. The two are not redundant. The tag covers the first paint, which happens before the app's script runs, and so prevents a flash of an opaque backdrop when the widget loads in Claude.

```html
<meta name="color-scheme" content="light dark" />
```